Dana writes software for a plant nursery, where staff say things like "check the seedlings in six weeks" or "turn off the misters in 90 minutes." Her workaround has been a separate Python helper for each unit of time, and the list keeps growing.

A single tool can cover these cases. In Claude tool use, a tool is a function that Claude asks the developer's code to run. The reminder example in the Claude Academy course on Claude with Google Cloud's Vertex AI includes one named `add_duration_to_datetime`. It handles seconds, minutes, hours, days, weeks and months, and it returns a formatted datetime string. In the course's test, adding 177 days to January 1st, 2050 returned "Monday, June 27, 2050 12:00:00 AM". Dana would list `add_duration_to_datetime_schema` among Claude's tools and add a case for the function in the course's `run_tool` dispatcher.